Ending a run early requires two passing checks. Until round MIN_ROUNDS is reached, a judge may conclude only after a worker has produced a complete written proof or disproof of the goal and two further workers have each gone through that exact text line by line and passed it. Raising the goal is the judge's alternative to concluding at that point. The rule comes from `siege`, the multi-round skill in the math-proof plugin for Claude Code.